A team may want its modeling conventions followed in a workbook and its slide template matched in a deck, even when a single request to Claude spans both apps. Claude handles this in Microsoft 365 cross-app mode by applying each set of rules in the app where it belongs, whether that is Excel, PowerPoint, Word, or Outlook. The mechanism is Skills, specifically the ones the user has enabled in Claude settings.